**Turning nested Snowflake data into rows and columns**

Expanding a nested array into rows in Snowflake takes a lateral flatten, and the alias it creates exposes each element's fields:

```sql
SELECT t.id, item.value:name::STRING as item_name
FROM my_table t,
LATERAL FLATTEN(input => t.data:items) item
```

A single value inside semi-structured VARIANT data is reached with a colon path plus a cast, as in `data:customer:name::STRING` or `data:items[0]:price::NUMBER`. The functions `GET_PATH(variant_col, 'path.to.key')` and `PARSE_JSON('{"key": "value"}')` are available too. Anthropic's knowledge-work-plugins repository documents these patterns in sql-queries, a skill of its Data Analyst plugin.